Every morning Mei's inventory script at a marketing agency reports exactly 20 agents, although she is sure the agency has built about 70. Nothing fails, and the count simply never rises.

The script calls List Agents (`GET /v1/agents`) in the Claude API's Managed Agents beta, and it is seeing the default page size. The optional `limit` query parameter sets the maximum number of results per page. Its default is 20 and its maximum is 100. For about 70 agents, Mei can ask for the largest page:

```bash
curl 'https://api.anthropic.com/v1/agents?limit=100' \
    -H 'anthropic-version: 2026-10-21' \
    -H 'anthropic-beta: managed-agents-2026-04-01' \
    -H "Authorization: Bearer $ANTHROPIC_API_KEY"
```

Since 100 is the ceiling, a larger collection spans several pages. In that case her script would pass the response's `next_page` cursor as the `page` parameter of the following request.